**What does `clear_at` do? I saw it on a system message in a teammate's code.**

It makes the message turn-scoped, which is the Claude API's way to give Claude a reminder for one turn. The message has `role: "system"` and `clear_at: "next_user_message"`, and the request carries the beta header `mid-conversation-system-clear-at-2026-08-21`:

```json
{
  "role": "system",
  "clear_at": "next_user_message",
  "content": "Summarize the failing tests before you edit any file."
}
```

Claude reads it until the next user message arrives. At that point the API clears it, and Claude stops reading it. A user message that holds only `tool_result` blocks counts, so in a tool loop the reminder ends at the next round of results. This works on models that accept mid-conversation system messages, and the cleared message should stay in your `messages` array.